At lunch, Ravi keeps ending up in debates with a senior embedded engineer about whether AI coding tools are any good. Neither changes his mind, and the arguments get longer each time.

The Claude Code champion kit, Anthropic's guide for people who help teams adopt Claude Code, treats such skepticism as healthy and expected, since engineers should be cautious about new tools. It also notes that arguing the general case is rarely the most effective response. Ravi can try three moves instead. He acknowledges the concern, offers a brief reframe, and proposes one concrete demonstration on the skeptic's own code. If the worry is trust, for example, he shows plan mode, in which Claude proposes changes for approval first, on a real file. One successful experience resolves most concerns.